**`managedSourcesBehavior`**

`managedSourcesBehavior` is a Claude Code setting that, when set to `"merge"`, combines the admin sources of managed settings. By default, Claude Code applies only the highest-ranked one that has a policy key and ignores the rest with no warning, apart from a few keys read from every admin source. The ranking is server-managed settings, MDM or OS policy, managed settings files, then the HKCU registry. Anthropic's enterprise guide to securing coding agents (November 23, 2026) gives an example: if an MDM profile turns on the sandbox and a managed settings file holds the egress allowlist, the allowlist never applies.